**Q: Can `prompt.messages` from an MCP `get_prompt` call go straight into Claude's `messages` field?**

Convert them first. Model Context Protocol (MCP) prompt messages are MCP types, and the Anthropic Python SDK's `mcp_message` helper turns each one into the Claude API message format. It takes a single message, so map it over the list. Here `client` is an `AsyncAnthropic()` instance and `mcp_client` is your initialized MCP session:

```python
from anthropic.lib.tools.mcp import mcp_message

prompt = await mcp_client.get_prompt(name="my-prompt")
response = await client.beta.messages.create(
    model="claude-opus-5-6",
    max_tokens=1024,
    messages=[mcp_message(message) for message in prompt.messages],
)
```

The helper is part of the `anthropic[mcp]` extra (Python 3.10 or later). If a message holds a value the Claude API doesn't support, such as an unsupported content type, conversion fails with `UnsupportedMCPValueError`.